**Web tools are enabled on my Managed Agent, yet searches and fetches come back with nothing. I thought `limited` networking only restricted the sandbox. What's wrong?**

The restriction covers the web tools too. When a Claude Managed Agents environment uses `limited` networking, `web_search` and `web_fetch` reach only the hosts in `allowed_hosts`. With no hosts listed, they return no page and no search result. That is the case for a TypeScript environment config like this one:

```typescript
networking: { type: "limited", allow_package_managers: true, allow_mcp_servers: true },
```

The fix is to list in `allowed_hosts` the sites that your job reads. Keep in mind that a listed host is also open to the sandbox, so the entry grants access beyond the two web tools.